**Q: My Zoom app needs to book and cancel workspace reservations. Which classic OAuth scope covers that?**

Use `workspace:write`. An OAuth scope is a named permission that an app requests, and the partner-built Zoom plugin for Claude in anthropics/knowledge-work-plugins keeps a list of Zoom's classic scopes in `skills/oauth/references/classic-scopes.md`, drawn from Zoom's developer docs. That file describes `workspace:write` as "Edit workspace reservation information" and attaches four APIs to it:

- Update workspace settings
- Create a reservation
- Update a reservation
- Delete a reservation

Booking maps to creating a reservation, and cancelling maps to deleting one. The fourth API, Update workspace settings, comes with the same scope even though its description mentions only reservations.